"Put the blue kettle and the toaster on sale," a busy appliance shop manager types, giving no percentage and no dates. Later he adds, "Maybe discount the whole store too."

The merchant agent's pricing-promotions skill in Anthropic's anthropics/commerce-agents repository treats these two asks differently. A promotion the operator asked for on named listings is staged, held for approval, in the same turn. When no depth or no dates were given, the skill tells Claude to use the smallest depth that meets the goal and the nearest window that fits the operator's words, and to name both in its text along with any reservation, such as thin stock. The preview is where the operator decides. An open-ended or storewide discount is raised as a question instead of being filled in, so the manager's second message gets a question back.